Before starting a new Remote Control session in response to `Trusted devices now required — run /remote-control to start a new session`, some Claude Code users have one extra check to make. Remote Control, which lets a phone or browser continue a local Claude Code session, has a requirement concerning two variables, and anyone who has set one of them should review it ahead of running `/remote-control`. The variables are `DO_NOT_TRACK` and `DISABLE_TELEMETRY`.